**Q: Minimal test token for Workload Identity Federation on Claude Platform. Header is just `{"alg": "RS256"}`, payload has `iss`, `iat` and `exp`. Enough?**

Two things are missing, and either one gets the token rejected. The header needs a `kid` (key ID) that matches a key in your issuer's JSON Web Key Set (JWKS), the set of keys Anthropic verifies signatures against. Anthropic rejects tokens without `kid`. The payload also needs a `sub` claim, which is required.

Once you move from a minimal token to real ones, watch the upper bound too. The JWT that you send in the `assertion` field of `POST /v1/oauth/token` must be at most 16 KiB, and Anthropic rejects anything larger.